Shift reports at a quarry are summarized by a product whose desktop admin tool is written in C# and whose backend is written in Go. A colleague's notes for setting up a customer with its own bucket list only snake_case field names, and the team needs the names for both languages.

One list covers both. The C# and Go SDKs share the same names for the Admin API fields that create a customer-linked Enterprise Frontier Safeguards (EFS) workspace on Claude Platform:

| Admin API field | C# and Go | Value |
| --- | --- | --- |
| `user_profile_id` | `UserProfileID` | The customer's user profile ID |
| `safeguards_storage` | `SafeguardsStorage` | The registered bucket |
| `transcripts_storage` | `TranscriptsStorage` | The same bucket |
| `external_key_id` | `ExternalKeyID` | The customer's key, if one was registered |

The two ID fields end in a capital `ID`. Both values are lasting: the workspace's customer can't be changed, and an attached key is permanent.